Giving Claude long-term memory that lasts across sessions is the stated purpose of one plugin in the Claude marketplace, and the plugin does this by way of Notion. It is called Notion Memory. Someone looking for a Notion-based way to let Claude's memory outlast a single session can find it at claude.com/marketplace/plugins/notion-memory, where the page offers an "Add to Claude" link.